# Handoff note: tracing settings in our C# travel-planner backend

To whoever takes over the Claude API integration: the Anthropic C# SDK gives us two places to adjust OpenTelemetry tracing, and this backend uses both.

The first place is the `OpenTelemetry` property, filled in when an `AnthropicClient` is constructed. It handles the content mode and the off switch. Our load-test script builds its own client with spans disabled, because we don't want spans from those calls:

```csharp
AnthropicClient quietClient = new() { OpenTelemetry = false };
```

That setting applies to `quietClient` alone, and the main client is configured separately.

The second place is the `OpenTelemetryRequest` option, which goes through `client.WithOptions(...)`. We use it to label all calls in one traveler's chat with a conversation ID:

```csharp
var conversation = client.WithOptions(options => options with
{
    OpenTelemetryRequest = new() { ConversationId = "conv_42" },
});
var message = await conversation.Messages.Create(parameters);
```

Notice that the message is created through `conversation`, the client that `WithOptions` returns. The lambda uses a C# `with` expression to set the option. When you add a new call to a chat, route it through that returned client.

You may search for the line that passes our tracer provider (the OpenTelemetry object that collects and exports spans) to a client. No such line exists, since the C# SDK has no setting for it. A provider subscribes instead, by calling `AddSource("com.anthropic.sdk.csharp*")`. If a second provider in the process adds the same pattern, it will receive the SDK's spans too.